From stoppage to morning report, the path in Anthropic's Claude for Manufacturing plugin has five stages. It begins when a machine stops. Claude then reads all the evidence together and ranks the likely causes, after which a technician works through that list at the machine. Finally `daily-production-report` takes the diagnosis and the downtime that resulted and places them in the downtime log and exceptions of the next report. The skill that defines this sequence is `breakdown-to-next-report`.